A junior administrator at a retail chain has just edited the collector's configuration to save usage logs from Claude Desktop on third-party (3P) to disk. It is late evening, nobody is working, and no log lines have appeared. She wonders whether she made a typo.

Two things still have to happen after she adds `file/claude`, the OpenTelemetry Collector's file exporter, to the logs pipeline. First, she restarts the collector. Second, someone runs a task or a Code session in Claude Desktop. After that, `/var/log/claude-otlp/logs.jsonl` gains lines of OTLP JSON, the JSON encoding of the OpenTelemetry protocol.

The folder `/var/log/claude-otlp` must exist before the restart, and the collector's account must be able to write to it. If the file still gains no records after a session has run, she checks the `otlpEndpoint` key, which holds the collector's address, and the collector's own log.